A computer science student reads Anthropic's list of planned features for its GitHub assistant and thinks she could build one of them over the summer. She also has an idea that is not on the list. She is unsure whether to start coding right away.

The Claude Code GitHub Action roadmap, ROADMAP.md in anthropics/claude-code-action, tells her what to do. Anyone interested in contributing to a planned feature, such as cross-repo support or customizable base prompts, is asked to open an issue to discuss implementation details with the maintainers. So her step for the planned feature is an issue describing how she would build it. Her unlisted idea has a place too: the maintainers say they welcome feedback on the planned features and are open to suggestions for new features not listed in the roadmap.